A bicycle shop owner has two warranty forms without typeable boxes. One is a PDF whose printed words are stored as text, and the other is a scan of a paper sheet. He wonders whether Claude should treat them the same way.

According to FORMS.md in the pdf skill of Anthropic's anthropics/skills repository, the choice depends on what structure extraction finds. Claude runs this on each form and checks the output:

```
python scripts/extract_form_structure.py <input.pdf> form_structure.json
```

If `form_structure.json` has meaningful labels, meaning text elements that correspond to form fields, Claude is told to use "Approach A: Structure-Based Coordinates". The skill marks this approach as preferred and describes coordinates taken from the PDF structure as more accurate. If the PDF is scanned or image-based and has few or no labels, as the paper scan may, Claude is told to use "Approach B: Visual Estimation".